Accenture cited its latest research in a testimonial for Anthropic's commerce agent blueprint, the set of reference shopping and merchant agents built on Claude. By Accenture's account, the research found that 85% of consumers are now open to collaboration with an AI agent. It also found that nearly three in four would trust a personal AI agent more than their best friend to make a purchase on their behalf. Both figures are Accenture's own.